`cma-dispatcher` is the Kubernetes Deployment of the dispatcher, the component that manages sandboxes in self-hosted Claude Managed Agents. During an upgrade, once sessions have finished, scale it to zero, wait for its running pods to go away, and delete the sandbox pods. Run the sequence for each environment, changing only the namespace after `-n`.

```bash
kubectl -n cma scale deployment cma-dispatcher --replicas=0
kubectl -n cma wait --for=delete pod -l anthropic.com/role=dispatcher \
  --field-selector=status.phase=Running --timeout=2m
kubectl -n cma delete pod -l anthropic.com/role=sandbox
```